**When a tool call outlasts the loop**

With async tools on the Claude Messages API, a response can come back with a stop reason such as `end_turn` while one of the tool calls is still running. A simple hand-written loop that quits as soon as `stop_reason` differs from `tool_use` would finish too early in that case. Switching to the SDK's tool runner does not help, since it lacks async tool support too. The pattern that fits is a dedicated async tool loop.